**Where to read a plugin MCP server's startup error in Claude Code**

Suppose an MCP server bundled in a Claude Code plugin fails to come up and you want the message it printed at startup. That message goes to a file at `~/.claude/debug/<session-id>.txt`. To get it, launch Claude Code with the `--debug` flag by running `claude --debug`, then read that file. Watching the terminal won't help, because `--debug` prints nothing there.